**Besides account settings and dashboards, what else does the Zoom plugin's Accounts reference cover?**

Four smaller groups of endpoints. The Zoom plugin in Anthropic's knowledge-work-plugins repository (`partner-built/zoom-plugin`) has a rest-api skill whose `references/accounts.md` file inventories the Zoom Accounts API by tag, a tag being a named group of related operations. Alongside the Accounts and Dashboards tags, it lists Data Requests with 5 operations, Information Barriers with 5, Roles with 8 and Survey Management with 4. Roles is the largest of these four and Survey Management the smallest. Every path in all of them is relative to the base URL `https://api.zoom.us/v2`. The file says it mirrors the official Zoom API Hub OpenAPI document for this product area.